Reverting the retention mode and contacting Anthropic go together, and doing only one leaves the job half done. This applies when you're preparing an AWS account to offer customers zero data retention (ZDR) on Amazon Bedrock, have set its mode to `none`, and are testing a Claude model that the allowed-modes check couldn't find. If Amazon Bedrock rejects the test over the retention mode, set the mode you noted beforehand again and get in touch with your Anthropic account team. The error that triggers both steps is a `ValidationException`.